The `/customer-research` skill, included in Anthropic's customer-support plugin, names several topics on which Claude should escalate or verify instead of answering directly. They are product roadmap commitments or timelines; pricing, legal terms or contract-specific questions; security, compliance or data handling questions; and questions that involve a specific customer's custom configuration.